Someone who wants to see how the Claude Code team really works, learn about a new release from those who shipped it, or put a question and receive a direct answer can do all three in one place. Anthropic offers this in its Claude Code webinar series, where attendees are taken through workflows in actual use by that team.